In an Anthropic-hosted Claude Code cloud session, the main conversation obeys the auto-compact percentage override while auto-memory extraction does not, and `/btw` is exempt in some sessions as well. This split dates from November 12, 2026, and version 2.1.323. The override is set with the environment variable `CLAUDE_AUTOCOMPACT_PCT_OVERRIDE`.